**Our Claude Desktop on 3P config allows just `~/Documents/Claude` as a workspace folder. I assumed one folder was the tighter choice. Anything wrong with it?**

It has a side effect you should fix by adding `~/Claude/Projects` to `allowedWorkspaceFolders`. Without that entry, Claude Desktop 20.24353.0 or later keeps project files in the Documents folder, and a personal iCloud or OneDrive account can sync that folder. The Restricted and Locked down example profiles for Claude Desktop on third-party (3P) use this value:

```json
[{"path":"~/Documents/Claude"},{"path":"~/Claude/Projects"}]
```

Two cases stay in Documents. Projects that already have files there keep using that folder. New projects use it too if the user's **Storage folder** is `~/Documents/Claude`.